**How to review a tear sheet made with the S&P Global skill**

The README of the S&P Global plugin in anthropics/financial-services says that generated outputs are not guaranteed to be correct and should always be verified. These checks compare a finished tear sheet with what the tear-sheet skill tells Claude to do.

1. **Open the data files in `/tmp/tear-sheet/`.** Files of retrieved data should hold raw values as the tools returned them. A pre-computed margin or growth rate is out of place there, since derived metrics belong to Step 3b (Calculate Derived Metrics), which writes `calculations.csv`.

2. **Recheck the arithmetic.** Step 3b validates five things before the document is generated: margin calculations, growth rates, segment totals, percentage columns and valuation cross-checks.

3. **Compare the description with the S&P Capital IQ (CIQ) summary.** Rule 11 forbids a verbatim paste. Sales/BD readers should get plain language, Corp Dev a product-focused account, IB pitchbook prose, and equity research a concise, thesis-oriented version.

4. **Read the synthesis sections for reasoning.** Rule 13 names Strategic Fit Analysis, Integration Considerations, Conversation Starters and Business Overview paragraphs as the places where the sheet earns its value. They should connect data points into a narrative, and a list of company names without context does not qualify.

5. **Check how the page budget was met.** The audience's reference file sets a default length and a numbered cut order. An overlong document should lose section 1 of that order entirely before section 2 is touched, with font sizes and margins kept at or above the template minimums.